**Six `ANTHROPIC_` variables and where each originates**

The `ANTHROPIC_` variables in a Claude Managed Agents (beta) spawn script, the script that launches a self-hosted sandbox per session, have three origins. `ANTHROPIC_SESSION_ID`, `ANTHROPIC_WORK_ID`, `ANTHROPIC_ENVIRONMENT_ID` and `ANTHROPIC_ENVIRONMENT_KEY` are set by the poller, `ant beta:worker poll --on-work`. `ANTHROPIC_BASE_URL` is present only when you set it on the poller's host. `ANTHROPIC_WORK_SECRET` is filled by the script itself, from the work item JSON that arrives on standard input:

```bash
ANTHROPIC_WORK_SECRET="$(jq -r '.secret // empty')"
export ANTHROPIC_WORK_SECRET
```